**Five labels for a proposed worker engagement**

Five outcomes are available once the classification tests have been scored against a proposed working arrangement: the worker is an Employee (W-2), an Independent Contractor (1099), a Temp via staffing agency, part of a Vendor/SOW engagement between two companies, or an Unclear / close call. Choosing the fifth carries an extra duty, since facts that point in both directions under one or more tests require Claude to identify the troublesome test and give the reason. These categories make up Step 4 of the worker-classification skill in Anthropic's claude-for-legal GitHub repository.